**Q: I assume the body-fill code in ppt-template-creator just calls `add_paragraph()` for every item. Correct?**

Not for the first item. The python-pptx pattern in the ppt-template-creator skill (anthropics/financial-services repository) finds the body placeholder by `placeholder_format.idx`, takes its `text_frame`, and clears each existing paragraph with `para.clear()`. The first item's text and level go into `tf.paragraphs[0]`, and only the remaining items use `tf.add_paragraph()`. Below, `content` is a list of `(text, level)` tuples, and `[CONTENT_IDX]` stands for the idx found when analyzing the template:

```python
for shape in slide.shapes:
    if hasattr(shape, 'placeholder_format'):
        idx = shape.placeholder_format.idx
        if idx == [CONTENT_IDX]:
            tf = shape.text_frame
            for para in tf.paragraphs:
                para.clear()

            content = [
                ("Section Header", 0),
                ("First bullet point", 1),
                ("Second bullet point", 1),
            ]

            tf.paragraphs[0].text = content[0][0]
            tf.paragraphs[0].level = content[0][1]
            for text, level in content[1:]:
                p = tf.add_paragraph()
                p.text = text
                p.level = level
```